The Rate Limits API, called with a Console Admin API key, reads a Claude Console organization's rate limits and sets limits for workspaces. The same key works with two reporting interfaces. The Usage and Cost Analytics API reports token usage and cost, and the Claude Code Analytics API reports on Claude Code productivity. All three apply to the organization in which the key was created.